Even a files-only AI security server has to return a verdict for one particular prompt, or enforcement won't resume by itself after sustained failures. Three minutes after the Inference hooks circuit breaker trips, Anthropic starts probing, no more than roughly once a minute, with a signed synthetic prompt free of user content. Answering allow or deny resets the breaker, whereas a webhook failure leaves it tripped for the next probe. You can recognize the probe as the **Test connection** prompt, with `source.application` set to `config-test`. Inference hooks are for Claude Enterprise organizations only.